**Decision guide: picking a cloud and API for cited answers from Claude**

Claude's citations feature returns the source passages that support each claim in an answer about your documents. Work through the questions below to see whether a planned deployment can use it.

*Are you building on Managed Agents?* Citations are not available there. The feature comes through the Messages API, so the part of your product that needs cited passages has to call the Messages API.

*Does your company run on AWS?* All three Amazon routes work. Amazon Bedrock, Amazon Bedrock (bedrock-runtime) and Claude Platform on AWS each support citations in the Messages API with all models. Citation support gives you no reason to prefer one of the three over the others.

*Does your company run on Google Cloud?* Claude Models on Google Cloud comes in an Anthropic managed variant and a Google managed variant. Both offer citations through the Messages API, and both do so for all models.

*Are you on neither cloud?* The Claude API and Microsoft Foundry complete the set. With those two added to the three Amazon and two Google Cloud options, seven platforms provide Messages API citations across all models, and the feature is stable on every one.

| Your situation | Citations? |
| --- | --- |
| Messages API on any of the three Amazon platforms | Yes, all models |
| Messages API on either Google Cloud variant | Yes, all models |
| Messages API on the Claude API or Microsoft Foundry | Yes, all models |
| Managed Agents | No |